Aisha's tool lets an agent go through scanned invoices, and once a run ends her code collects the page pictures from a folder to build thumbnails. She is upgrading the Claude Agent SDK for TypeScript and needs to know if that approach still holds.

It does not from version 0.3.335, which changed the PDF page results of the Read tool. The page images should no longer be read from `file.outputDir` afterwards.

Two ways remain. Aisha can read the images from `tool_result`, which carries the result of the Read call. Alternatively, she can read them in a `PostToolUse` hook, which runs after the tool is used, provided that it is a hook the call waits for. She chooses `tool_result` and deletes the step that scanned `file.outputDir` at the end of the run.